**An estimator's guide to reading a bid/no-bid recommendation**

These questions help an estimator review what the `customer-inquiry-intake` skill of Claude for Manufacturing, a plugin in anthropics/claude-plugins-official, returns about a customer's request for a quote.

**Does a `no_bid` settle the matter?**
It does not. The skill instructs Claude never to present a no-bid as a decision, since its knowledge stops at the data. Three things in particular lie outside its view: the relationship with the customer, any strategic reason for accepting a marginal job, and a recent conversation such as one held at a trade show.

**Was manufacturability checked?**
That depends on whether the plant has a capability profile, the record of materials, processes, size envelope, demonstrated tolerances and certifications captured during `onboarding`. If there is none, Claude had nothing to check the request against. The recommendation is then constraint-free, and the skill requires Claude to say so.

**Why must that be spelled out?**
Without the statement, a "bid" that skipped the check and a "bid" that passed it would read identically, and the estimator could not tell them apart.

**Where does the requirement come from?**
The skill's bid/no-bid reference points to the shared file `shared/absent-is-not-zero.md`, written there as `../../../shared/absent-is-not-zero.md`. The reference cites it for the rule that a recommendation has to name what it was unable to check. A recommendation that omits this is the failure the rule exists to prevent, because it appears just as confident as one that checked everything.